**Why would the server block a harmless shell command before I can approve it?**

*Self-hosted Claude Managed Agents, permission policy `always_ask`. Most `bash` calls prompt me, but a few get denied outright.*

Those commands most likely contain invisible or control characters. Some of these characters can hide text, so under `always_ask` your server denies the call and shows no prompt.

Check for the two likely culprits: Windows line endings and non-breaking spaces that came in with pasted text. A command can read as perfectly ordinary and still carry them.

To get the call through, have the agent write any invisible or control characters in the command as escape sequences.